**Q: Is there a real example of explicit cache breakpoint placement for a multi-turn Claude API conversation? I keep guessing where to put them.**

One concrete layout comes from the code behind Anthropic's own prompt caching measurements. The Claude API skill that ships with Claude Code added caching to that code, and it used three explicit breakpoints, meaning markers in the request that tell the prompt cache where a cacheable prefix ends:

- one on the system block
- one on the most recent user turn
- one on the user turn before that

This describes what the skill did on that particular codebase. To have it add caching to your integration, give Claude Code the prompt `/claude-api add prompt caching to this integration`.